**Q: So the severity ratings reflect our own playbook, and Claude should ask us when a clause doesn't fit it. Have I got that right?**

Yes on both points. The `vendor-agreement-review` skill in Anthropic's commercial-legal plugin always applies severity against the team's playbook in `~/.claude/plugins/config/claude-for-legal/commercial-legal/CLAUDE.md`, which records that team's positions rather than market standard. If a contract term doesn't map cleanly to a playbook position, the skill tells Claude to do two things. First, it should ask you which severity bucket the term belongs in: Critical, High, Medium or Low. Second, it should offer to record your answer in that same `CLAUDE.md` file.